**Building an enum of caller types for Claude's tool calls. Do I need a member for each code execution version?**

One member covers programmatic calls. In programmatic tool calling on the Claude API, Claude's code calls your tools from a code execution container, and each resulting `tool_use` block has a `caller` field. Response blocks always tag that caller as `code_execution_20260120`, whichever version the request declared. Sending `code_execution_20260521` doesn't change the tag, so an enum member for it would never match a response. In Python, working on a block parsed from the response JSON:

```python
def is_programmatic(block):
    return block["caller"]["type"] == "code_execution_20260120"
```

The other value to include is `"direct"`, used for traditional tool calls. The string `"code_execution_20260521"` remains acceptable on the request side, in a tool's `allowed_callers`.